App-store age verification is required by new laws in certain US states. Under these laws, app stores must verify their users' ages and share that information with app developers. Claude uses the shared age information to enforce its minimum age requirement, under which a person must be at least 18 to create and use a Claude account. The legal requirement is being rolled out in stages across different states.